**Is search broken? I pasted an exact sentence from a Cowork session that ran in the cloud and got nothing back. My company has Claude Enterprise with CMEK.**

Search is working as designed. In a Claude Enterprise organization with a customer-managed encryption key (CMEK), Cowork sessions in the cloud aren't indexed, so the text inside them can't be found by searching. Only their titles are matched.

Cloud runs of scheduled tasks follow the same rule. To locate the session, search for words from its title. If it's titled "Vendor comparison", type that, because a sentence from the body won't produce a match.